"View last move" is an option in the Claude Design menu in Claude. It displays the most recent organization-wide move from standalone Claude Design (claude.ai/design), no matter how long ago that move ran. As a result, a reason it gives for a design system failing to move may be out of date.